**Qualified invoices issued by Anthropic**

Qualified invoices are the documents from Anthropic that corporate customers in Japan use to receive input tax credits. The credits relate to Japanese consumption tax (JCT), the 10% tax on Anthropic services effective April 1, 2026. They are available to corporate customers who are subject to consumption tax. For details, such a customer should contact its tax representative.